Rosa runs a small online tutoring business and is adding a text conversation panel beside the live video lessons on her website. She uses Claude for development and wants help that is specific to Zoom.

The Zoom plugin for Claude fits this job. It is a partner-built plugin kept in Anthropic's knowledge-work-plugins GitHub repository under `partner-built/zoom-plugin`, and it helps plan, build and debug Zoom integrations. Its README says it routes users into the right Zoom references without making them read the whole doc tree first.

Inside the plugin's video-sdk skill is an example guide at `skills/video-sdk/web/examples/chat.md`, which describes itself as a complete guide to implementing chat in the Zoom Video SDK for Web. It covers sending and receiving messages, history, privileges and file transfer. Rosa installs the plugin directory as a local Claude plugin.